**Which rate applies to tokens spent inside a run?**

Tokens that an agent consumes while working for an agent-written program get the same treatment as tokens consumed elsewhere in a Claude Managed Agents session: each model's own rates apply. No single figure covers every model, and the price of a cache read, for example, differs from one model to the next. Nothing is added for the orchestration, because the workflow run (one execution of such a program, a beta feature) has no price of its own.